A support engineer named Malik notices something odd. In his team's Slack channel, Claude can pull information from a service that the admin connected for the channel. When he asks the same question in a one-to-one direct message (DM), Claude can't reach that service, and he has taken to copying results from the channel into the DM by hand.

The difference comes from how Claude Tag, Anthropic's Claude agent in Slack, runs DMs. A one-to-one DM runs on Malik's own Claude account rather than on the organization's agent. It also uses the connectors on his own Claude account rather than the channel connections. For work that depends on a channel connection, Malik mentions `@Claude` in that channel. In the one-to-one DM, he sticks to tasks that the connectors on his own Claude account can serve.